An old pod on a Helm install delays the tool call test of a Claude Enterprise MCP tunnel. While switching to a certificate authority (CA) that setup added, the deployment gets a rollout restart to serve the new certificate, and an Owner then confirms that the install's CA fingerprint matches the added CA. Even with that match, wait until no old pod is left before testing the tunnel with a tool call. Argo CD and `kubectl apply` installs follow the Helm instruction wherever their tool has none of its own.